Kenji leads quality assurance for a mobile game studio. His team already keeps its grading checklist for bug triage reports as a file, while a colleague just wants to type three criteria directly into the Terraform configuration. They ask which approach works.

Both do. In the Anthropic Terraform provider, the `anthropic_beta_deployment` resource lets a session start with a `user_define_outcome` event, and that event's `rubric`, which says how to grade the outcome, is given either as a file reference or as text. The file form uses `file` with the rubric file's `file_id`:

```terraform
rubric = { file = { file_id = var.rubric_file_id } }
```

The text form uses `text` with a `content` string:

```terraform
rubric = { text = { content = "Severity, steps to reproduce, affected build." } }
```

Kenji can point at the existing file, and his colleague can write the criteria inline.